**Troubleshooting Enterprise Frontier Safeguards on Claude Models on Google Cloud (Anthropic managed)**

These entries cover Enterprise Frontier Safeguards (EFS), which is in beta.

**A Claude Console link seems to land in the wrong place.** Links follow the Anthropic organization that the browser is signed in to. Look under **Settings** > **Organization** for **Google Cloud project number**, which has to match your project's number (the project ID is a different value). No such row probably means another organization. Enter from the Google Cloud console instead: open Claude Platform, pick the project, choose **Anthropic managed**, then click **Open Claude Console**.

**The Enterprise Frontier Safeguards card can't be selected for a workspace.** Check whether the workspace is on **Legacy ZDR**, the Legacy Zero Data Retention arrangement. Existing workspaces on it can't take the card. Make a new workspace and select the card as you create it.

**You want your own encryption key.** Customer-managed keys must be turned on for the organization. That requirement adds to the two basics, EFS access for the organization and `roles/claude.admin` on the Google Cloud project.

**You want the Compliance API off.** In a Claude Console organization with EFS, you can't do that yourself. Its parent organization and the other organizations under that parent don't inherit it from this one.

**Your team can't read stored requests and responses.** Workspaces that retain data may hold copies once the organization has EFS access, in your bucket or in Anthropic-managed storage. A copy becomes readable only if you connect **Safety Case and Transcript storage** or Anthropic flags it for your review. Reconfiguring settings won't delete what is already stored.